Every quarter, a facilities coordinator compiles an inventory of the Cisco and Polycom meeting rooms that her firm manages through Zoom. She asks a colleague to automate the report without giving the script the power to change any room.

The permission that fits is the classic OAuth scope `crc_rooms:read:admin`. According to the classic scopes reference in the Zoom plugin for Claude (`anthropics/knowledge-work-plugins`), it views all managed Cisco and Polycom rooms information through four APIs: Get a Managed Room, List Managed Rooms, Get a Room Template and List Room Templates.

Changes belong to a separate scope, `crc_rooms:write:admin`. Its associated APIs create, update and delete managed rooms and room templates. The colleague requests only `crc_rooms:read:admin` for the inventory and would add the write scope if the script ever had to create, edit or remove rooms.